**If I wrap a runner variable in quotes inside an `sh -c` string, that's safe, right?**

No. In a wrapper script or `command` hook for a Claude Code self-hosted environment (public beta on Team and Enterprise plans), don't substitute a runner-provided value into a string that `eval` or `sh -c` runs, even inside quotes. Those values can hold JSON, sentences, or other characters a shell acts on. Have the string reference the variable instead:

```bash
# Wrong: the value is substituted into the string that runs
sh -c "echo '${CLAUDE_CODE_REMOTE_SLACK_THREAD_URL:-}'"

# Right: the string references the variable
sh -c 'echo "${CLAUDE_CODE_REMOTE_SLACK_THREAD_URL:-}"'
```

In the second form, the inner shell expands the variable itself, so the value never becomes part of the command text.